**Q: I work in marketing and can't program. I was told that making a Claude skill is a developer job. True?**

That's mistaken. Anyone can create a skill for Claude by writing instructions in Markdown, and simple skills require no coding at all. A skill is a folder of instructions, scripts, and resources that teaches Claude to do a specific task repeatably, and a simple one can rest on written instructions, such as your brand style guidelines for presentations.

Code becomes relevant only if you want more advanced functionality. In that case, you can attach executable scripts to a custom skill, meaning a skill that you or your organization creates.